**Could someone post a whole runnable Python skeleton for the Claude Files API? I've only seen fragments.**

A full script creates the client, uploads the file, uses its ID in message requests and then deletes it:

```python
import anthropic

client = anthropic.Anthropic()

uploaded = client.files.upload(
    file=("contract.pdf", open("contract.pdf", "rb"), "application/pdf"),
)

response = client.messages.create(
    model="claude-opus-5-6",
    max_tokens=16000,
    messages=[{
        "role": "user",
        "content": [
            {"type": "text", "text": "Summarize the payment schedule."},
            {"type": "document", "source": {"type": "file", "file_id": uploaded.id}},
        ],
    }],
)

client.files.delete(uploaded.id)
```

Add as many requests as you like before the last line, all using `uploaded.id`. The cleanup step matters because files persist until deleted or until an optional expiry. Install SDK 0.124.0 or later and send no beta header. The Files API isn't available on Amazon Bedrock or Google Vertex AI.